Seeing no output store ID on a Claude Managed Agents dream that has just turned `running` is expected behavior. The workflow behind the dream, a research preview job on the Claude API that rebuilds an agent's memory store, first has to clone the input store. Only after that cloning does the new store's ID get listed. The field to check again a little later is `outputs`, spelled `Outputs` in the C# and Go SDKs, which can be briefly empty at this stage.